`message`, `header` and `styled_text` are the three text components of a Zoom Team Chat message card, as listed in the Zoom plugin's message card reference in Anthropic's knowledge-work-plugins repository. A `message` holds plain text. A `header` holds title text and accepts an optional `style` object. A `styled_text` component holds text with markdown-like styling for bold, italic and code.

```javascript
{ "type": "message", "text": "Hello, this is plain text" }
```

```javascript
{
  "type": "header",
  "text": "Main Heading",
  "style": { "bold": true, "italic": false }
}
```

```javascript
{ "type": "styled_text", "text": "**Bold** *italic* `code`" }
```